A community theater's scheduling tool emails directors a full production bible written by Claude. One director's copy stopped in the middle of the lighting cues, even though the Go backend creates its Anthropic SDK client with `betaresumption.WithResumes()` and had treated every returned response as done.

That helper automates Resumable Messages, the Claude API beta in which a paused assistant turn continues through a resumption token. For requests via `client.Beta.Messages`, the Go SDK resumes the turn and returns all the output as one response. Completion is not guaranteed, though. The response can be unfinished in two cases: the turn used up the limit on resuming requests set for the client, or the turn got no token. The backend therefore has to check the last response before sending the email. A `stop_reason` of `end_turn` means that the turn is finished.